Less than three months was enough to index 14,000+ companies in 27 global markets, according to an Anthropic article dated April 30, 2026. The same index held 26M+ SEC filings, along with 50M+ public documents and 1M+ private documents. Consensus estimates, private data, IR presentations and earnings call transcripts are among the material it covers. These growth figures belong to Kepler, a startup founded in 2025 whose financial research platform uses Claude for reasoning and interpretation.